A dental supply distributor wants its ordering agent to ask before it issues store credit through a function that runs on the company's own servers. In Claude Managed Agents (beta), such a function is a custom tool, and it can carry a permission policy, a rule that controls which calls can run. The developer adds a `permission_policy` field to the tool's definition; Java and PHP spell it `permissionPolicy`, while C# and Go use `PermissionPolicy`.

```json
"permission_policy": {"type": "always_ask"}
```

One job comes before that edit. Because the application executes custom tools itself, it has to act on each call's outcome, recorded in `evaluated_permission`: run on `allow`, approve or deny first on `ask`, skip on `deny`. A handler that ignores the outcome can issue credit for a denied call, or for one still awaiting approval.